**Decision guide: Scriptivox plan or API credits when connecting to Claude**

The Scriptivox plugin in the Claude marketplace transcribes audio and video using the user's own Scriptivox account. Connecting it involves two choices: which part of the account the plugin draws on, and how much Claude may do.

**Option one: the Scriptivox plan.** Choosing the plan gives the plugin the same minutes and limits that apply on the Scriptivox website. This option fits a user who wants transcription through Claude to follow the terms of the plan they already have.

**Option two: API credits.** Choosing API credits puts the plugin on the account's credits instead of the plan. On this option, Scriptivox's listing says, Claude can hand the user a checkout link, and the user completes the payment on that page personally.

**What holds for both.** According to the listing, Claude never pays for anything through the plugin. Whichever option is picked, the user also sets, at the time of connecting, how much Claude is allowed to do.

**Tools that concern the account and the product.** Among the plugin's tools, six relate to account or product information:

| Area | Tools |
|---|---|
| Account | `get_account`, `get_credits`, `get_billing_history` |
| Product | `get_pricing`, `get_product_info`, `get_supported_languages` |